Only two fields are mandatory in the YAML frontmatter of a skill for Claude. One identifies the skill with a kebab-case value such as `skill-name-in-kebab-case`. The other explains what the skill does and when it should be used, with specific trigger phrases included. Both sit between --- delimiters in SKILL.md. According to Anthropic's skills guide, those required fields are name and description.

```yaml
---
name: skill-name-in-kebab-case
description: What it does and when to use it. Include specific trigger phrases.
---
```